**One-line heads-up to post before starting a paid Claude eval run. What format?**

State the scope like this:

```
N cases × R reps on <model>, ~Z minutes
```

N is the number of eval cases, R is how many repetitions each case gets, and `<model>` is the Claude model under test. Z is the expected duration. It comes from a timed pilot run of M cases: take the pilot's wall-clock time and multiply by N/M, with no guessing involved.

For example, a pilot of 10 cases at 2 reps each finishes in 4 minutes, and the full set has 50 cases. Z is 4 × 50/10 = 20, so the line reads "50 cases × 2 reps on `<model>`, ~20 minutes."